**My MCP App has no border around it in Claude on the web. Any reason to bother with a border setting?**

Portability is the reason. Claude web's default is already borderless, but other hosts differ and may wrap your widget in their own bordered card. Setting `prefersBorder: false` in the UI resource's `_meta.ui` object asks the host not to do that, so you aren't depending on one host's default. The setting goes on the content entry that you return when registering the resource with `registerAppResource`:

```ts
_meta: {
  ui: {
    prefersBorder: false,
  },
},
```

Along with a transparent `html` and `body` and a declared `color-scheme`, this lets the conversation background show through behind your widget.